**Q: I've been designing systems for years, and I want to know how concrete the `code-architect` blueprint is. Does it get down to files, or stay high level?**

It gets down to files. The `code-architect` agent in Anthropic's Feature Development Plugin produces an implementation map that names specific files, along with a build sequence divided into phases. Its output has five parts in all:

1. the patterns and conventions it found in the codebase
2. an architecture decision with its rationale
3. a complete component design
4. an implementation map with specific files
5. a build sequence with phases

The agent runs automatically in Phase 4 of the `/feature-dev` workflow and can also be invoked manually.